An invoicing product's release pipeline publishes a new version of an existing skill and prunes an old version. The developer documenting the pipeline's access writes down `skills.create` for the first step and `skills.delete` for the second. Both guesses are wrong.

On Claude Models on Google Cloud (Anthropic managed), adding or removing a version falls under the IAM permission `skills.update`:

| Permission | Routes |
| --- | --- |
| `skills.create` | `POST /v1/skills` |
| `skills.update` | `POST /v1/skills/{skill_id}/versions` and `DELETE /v1/skills/{skill_id}/versions/{version}` |
| `skills.delete` | `DELETE /v1/skills/{skill_id}` |

`skills.create` applies only to making a skill, and `skills.delete` only to removing the skill itself. Her pipeline touches versions alone, so `skills.update` is the permission both steps need. All three permissions are in `roles/claude.user` and `roles/claude.admin`, while `roles/claude.viewer` has none of them.